A developer debugging a prompt often wants to read how Claude got to its answer, and some apps want to show that reasoning to users. In the Claude Messages API, a readable summary serves both needs, and a request costs the same whether or not the summary is included. The summary appears in every thinking block once `display` is set to `"summarized"` in the `thinking` parameter, written in the Python SDK as:

```python
thinking={"type": "adaptive", "display": "summarized"}
```